At a company that makes scheduling software, a team lead named Adaeze has to decide which code changes need a person's sign-off. Her first idea is to go by who wrote them, waving through veterans and scrutinizing newcomers, but she suspects that a trusted engineer can still make a dangerous change.

Anthropic's webinar "How the Claude Code team does code review," scheduled for November 18, 2026, announced a topic that takes the other basis: how to scale human approval by risk, "with tiers set by the change rather than the author." Under that approach, the level of approval depends on what is being changed, and the identity of the writer does not set the tier. It fits the way Anthropic describes its own review process, in which most reading moved to machines and human attention is focused where the risk is.